Up to 1,000 entries per organization is the limit Anthropic sets on the list of network addresses from which an organization's API keys may reach covered services. An entry can be an individual address in either IPv4 or IPv6 form, or a CIDR range, which covers a block of addresses at once. These are the size limit and accepted formats of the IP allowlist, a beta feature configured in the Claude Console.